Food truck owners use a menu-costing app, and the app's founder wants a true cost per menu. Her spreadsheet takes the two summary token counts from each response and applies one price. It has no row for the stronger model that weighs in on pricing strategy.

That model is reached through the advisor tool on the Claude Messages API (beta, header `advisor-tool-2026-03-01`). An advisor call is a separate sub-inference with its own billing rate, so its tokens are left out of the top-level `usage` totals, which reflect the executor (the main model) only.

The `usage.iterations[]` array has the split. Entries with `type: "advisor_message"` are billed at the advisor model's rates, and they are the only place the advisor's tokens appear. Entries with `type: "message"` belong to the executor and are billed at its rates. The spreadsheet needs both kinds, each priced by its own model.